After paging back to reread an earlier message from a Claude Managed Agents session, you may notice that the terminal no longer keeps pace with the agent. In `ant beta:sessions connect`, which needs `ant` CLI version 1.32.0 or newer, this is expected: moving up through the transcript suspends following. Page Up and Page Down handle the movement, and following picks up again when you hit End.